A gifted-program coordinator is handed an "advanced" worksheet that repeats the regular questions on two more paragraphs and swaps in harder words. She needs a way to judge whether it is worth giving out.

Anthropic's `k12-lesson-differentiation` skill includes an above-level extension quality test in rule R7 of its ELA reference. Every extension must answer one question: "what new thinking does this require that the at-level student isn't already doing?" If no new thinking can be named, the extension is cosmetic and should not ship.

Three kinds are rejected: more of the same, a notation or vocabulary swap only, and restatement. The worksheet in her hand shows the first two, since extra paragraphs are more of the same and harder words are a vocabulary swap. The rule also avoids padding: if only one meaningful extension fits the lesson, only that one is included.